An open-source maintainer, Oluwaseun, receives more code submissions than he can examine closely. He wants automated help that locates bugs in a proposed change and repairs them, with each stage given only narrow powers and a ceiling on spending.

He can work through `CMA_review_pull_requests.ipynb`, a cookbook for Claude Managed Agents, Anthropic's hosted runtime for stateful, tool-using agents. The notebook finds, proves and fixes the bugs in a pull request. It gives each step its own agent, equipped with only the built-in tools that step needs. Both versions of the code are mounted as session resources, so they are available inside the session. Each session is capped with a budget. A Managed Agents budget's amount is expressed in cents, so "500" means $5, which Oluwaseun should keep in mind when setting his caps.